A support engineer named Halima is reproducing a customer's problem with a locally launched MCP server. She starts it from the MCP Inspector, the connection fails, and nothing on the screen in front of her explains why. Her first thought is to rerun the server by hand in another terminal to see what it prints.

The Inspector already shows that output. For a stdio server, one that the Inspector spawns as a process, the server's `stderr` lands in the **Console** tab. In the web UI Halima opens the Console tab, and in the TUI, the Inspector's terminal interface, she reaches the same tab with the `o` key.

Most stdio servers write their diagnostics to `stderr`, so the Console tab is the first place to check whenever a connection fails for no visible reason.